An application that shouldn't wait the default 10 minutes on non-streaming Claude API calls can shorten the wait once, at client construction, rather than call by call. In the Anthropic Ruby SDK, the keyword for this is `timeout`, given in seconds, so `Anthropic::Client.new(timeout: 20)` sets a 20-second default for all requests from that client. Consider your streaming code before picking the number, since the same setting cuts off a stream that lasts longer.